Tool and parameter names in calls from Claude Sonnet 5.5 are occasionally a little off from what was declared. The tool name may differ only in letter case, as when `bash` arrives for a tool declared as `Bash`. A known parameter may also come through under a slightly different name. The harness, meaning the application code that executes tool calls and returns results, shouldn't treat either slip as a fatal error.